**Cleanup scripts cannot delete an agent**

A cleanup script for Claude Managed Agents (beta) will find no way to delete agents, because the SDKs offer no such method. Agents can be created, retrieved, updated, listed and archived: `create`, `retrieve`, `update`, `list` and `archive` on `client.beta.agents` in Python and TypeScript, or `New`, `Get`, `Update`, `List` and `Archive` on `Agents` in Go. Archiving can't be undone, leaves the agent read-only and blocks new sessions from referencing it. To see an agent's versions, call `agents.versions.list`, or `Agents.Versions.List` in Go.